**Reference: the 24 tools of the Superhuman Mail plugin for Claude**

The Claude marketplace listing for Superhuman Mail, an email and calendar plugin for Gmail and Outlook, names 24 tools. They are arranged here into five groups according to their names.

Drafts and sending account for seven tools:

```
create_or_update_draft
get_draft
list_drafts
discard_draft
send_draft
get_draft_send_status
undo_send
```

Another seven read and search mail:

```
query_email_and_calendar
list_threads
get_thread
get_message
get_attachment
get_labels
list_splits
```

Six tools manage the inbox and the user's accounts:

```
update_thread
trash_thread
mark_spam
unsubscribe
update_personalization
list_accounts
```

The calendar has two tools of its own:

```
create_or_update_event
get_availability
```

Read statuses, which concern whether recipients have opened an email, have the last two:

```
get_read_statuses
get_read_status_feed
```

The groups add up as seven, seven, six, two and two, for 24 in total. A few naming patterns help in remembering them. Drafts and events share the `create_or_update_` prefix, so one tool name covers both making and changing the item. Threads appear in four names: `list_threads`, `get_thread`, `update_thread` and `trash_thread`. The `list_` prefix appears four times as well, for splits, threads, accounts and drafts. Only `query_email_and_calendar` mentions both email and the calendar in its name, and `unsubscribe` is the one tool whose name is a single word.